**A tool connection that won't switch back on**

Last month Lucía, a mobile developer, turned off a server that links Claude Code to her issue tracker. Today she opens `/mcp`, where Claude Code lists its MCP (Model Context Protocol) servers, and turns it back on. Claude Code declines and shows:

```text
MCP server <name> is blocked by enterprise managed policy
```

Two actions in `/mcp` can bring up this message: selecting **Reconnect** on a server, and turning a disabled server back on. In both cases a setting that restricts MCP servers blocks that server, so Claude Code refuses to connect it.

Lucía first checks her own user and project settings files for a restricting setting, such as a `deniedMcpServers` entry that matches the server, and changes or removes it. If nothing there explains the block, she asks her administrator which managed setting is responsible.